**Editing a draft: four wrong sentences about Claude Code**

A colleague drafted an internal introduction to Claude Code, Anthropic's coding tool. Four of its sentences needed correcting, and the editor's comments follow each one.

> "Claude Code is a tool for generating new code and nothing else."

This is too narrow. According to the Claude Help Center, Claude Code lets you use Claude in your terminal to write, review, and ship code. The draft keeps the first verb and drops the other two.

> "It can only be used in a terminal."

Remove "only." The terminal, the text window where commands are typed, is one place to use Claude Code. Using it in the cloud is another option, and the introduction should name both.

> "It has nothing to offer on security."

Automated security reviews are part of what Claude Code offers, so this sentence has to go. The replacement should name the capability so that readers can search for it.

> "Developers who rely on screen readers will need a different tool."

A screen reader is assistive software that speaks the text on a display. The Claude Code CLI, its command-line interface, can be used with one. The corrected sentence should say "CLI," because the statement is about that interface specifically.

Revised paragraph: "Claude Code brings Claude to the terminal for writing, reviewing, and shipping code, and it can also be used in the cloud. It offers automated security reviews. Its CLI can be used with a screen reader."